**What auto permission mode does to an uncovered tool call**

Auto permission mode, which workflows in the anthropics/claude-code repository select through the Claude Code action's `claude_args`, is set with:

```
--permission-mode auto
```

According to that repository's `CLAUDE.md`, the mode governs a tool call that meets two conditions: it needs permission, and the step's allowed tools do not cover it. Such a call runs only if Claude Code's safety review passes it. `CLAUDE.md` counts this mode as the third of three protections for GitHub Actions jobs that call Claude.